# Self-Check Exercises: Claude API Stream Events

These exercises concern the Server-Sent Events (SSE) that the Claude API returns when a response is streamed over raw HTTP.

**Exercise 1.** Put the event types of a simple text response in order: `message_delta`, `content_block_stop`, `message_start`, `message_stop`, `content_block_delta`, `content_block_start`.

*Answer.* `message_start`, `content_block_start`, `content_block_delta`, `content_block_stop`, `message_delta`, `message_stop`. The three block events sit between the message's opening event and its two closing events.

**Exercise 2.** One boundary event is rich and the other is bare. Which is which?

*Answer.* The first event is the rich one, because `message_start` wraps the message object: `{"type":"message_start","message":{"id":"msg_...","type":"message",...}}`. The last event is bare, and its entire payload is `{"type":"message_stop"}`.

**Exercise 3.** How much of the reply is contained in this event, and which event closes what it opens?

```
event: content_block_start
data: {"type":"content_block_start","index":0,"content_block":{"type":"text","text":""}}
```

*Answer.* None of the reply is there, since a text block opens with empty text. The matching close is `{"type":"content_block_stop","index":0}`. Content block events carry the block's `index`, and both of these refer to block 0.

**Exercise 4.** A log shows `message_start`, `content_block_start` and several `content_block_delta` events, and then the connection drops. May the application store the collected text as Claude's finished answer?

*Answer.* It should not. The log lacks `content_block_stop`, `message_delta` and `message_stop`, so the stream never reached its end. An interrupted stream may leave incomplete content, and streaming code must be written to handle a partial response of this kind.